An event consumer that wants to know when a Claude Managed Agents session lost its spend cap will not find a dedicated removal flag to check. The platform shows the change through the value of the budget field, which arrives as null once the session budget has been removed, a step that cannot be reversed. The consumer should therefore read `session.updated` events and look for `budget: null`.